Every Monday, a mobile banking app's QA lead exports the open tickets from Linear and pastes them into a prompt so that an agent can summarize regressions. She wants the agent to reach the tracker itself.

On Claude Managed Agents, an MCP (Model Context Protocol) server fits. These servers expose standardized third-party capabilities for services such as Asana, GitHub and Linear. Connecting one takes two entries at agent creation. The `mcp_servers` entry declares which server to connect to, and an `mcp_toolset` entry in `tools` grants the agent that server's tools:

```json
{
  "mcp_servers": [
    { "type": "url", "name": "linear", "url": "https://mcp.linear.app/mcp" }
  ],
  "tools": [
    { "type": "mcp_toolset", "mcp_server_name": "linear" }
  ]
}
```

Anthropic's orchestration layer runs the MCP tools, so her application doesn't execute those calls. Credentials are not part of this definition. They go in a vault, which is attached with `vault_ids` on session create.